The Vulnerability detection agent is Anthropic's open-source tool for vulnerability detection, a capability also available in Claude Security. Anthropic says Claude reads source code the way a researcher does, reasoning about reachability and exploitability, and so catches vulnerabilities that static tools often miss. A separate triage pass then re-verifies every finding to help reduce false positives.